**How do I call the investigation query command in employment-legal? Just the question?**

The question alone isn't the expected input. In the Employment Counsel Plugin from Anthropic's claude-for-legal repository, the `investigation-query` skill is invoked as `/employment-legal:investigation-query`, and its argument hint is "[matter name] [question]". You give the matter name first and then the question you want answered from that matter's investigation log. The skill's own examples put the matter name on the command line and the question beneath it:

```
/employment-legal:investigation-query [matter name]
What did the respondent say about the December team dinner?
```

Replace `[matter name]` with the name of your matter.